**Q: I thought Anthropic's Enterprise Frontier Safeguards had always let vendors pass zero data retention along to their clients. Wasn't that the case from the start?**

No. Before Anthropic's announcement of December 17, 2026, zero data retention under Enterprise Frontier Safeguards (EFS) covered only a company's internal use of Claude. Extending it to a company's own customers went through a private beta first, in which Anthropic customers like Blitzy, Grok Build, and Harvey had been working to bring it to the people they serve. In the same announcement, Anthropic said it had been developing EFS with over 100 customers, a group that included a quarter of the Fortune 100.